Dividing the character count by a fixed number is how a screenplay feedback service currently estimates the size of each submitted script before passing it to Claude. The developer, who works in C#, wants a real figure in place of that rule of thumb.

Token counting in the Claude API supplies it. The C# SDK method is `client.Messages.CountTokens`, which takes a `MessageCountTokensParams` holding the model and the messages, and returns a `MessageTokensCount`:

```csharp
MessageTokensCount result = await client.Messages.CountTokens(new MessageCountTokensParams {
    Model = "claude-opus-5-6",
    Messages = [new UserMessageParam { Content = "Hello" }],
});
long tokens = result.InputTokens;
```

For the service, the script's text replaces `"Hello"`. The count of input tokens is read from `result.InputTokens` as a `long`. Note that the parameter class is `MessageCountTokensParams`, a separate type from the `MessageCreateParams` used to request a reply.